A loose matching rule widens the set of JWTs that can authenticate as your app in signing in with Claude (beta), because `auth.claude.com` takes any token from your identity provider that fits. Tighten the rule as far as your back end permits. The Claude Console gives two ways to write it: claim conditions, found under **Advanced match options**, or a match against the token's `sub` claim, entered as the **Subject pattern**.